A marked user profile on the Claude API stands for exactly one customer: the one whose zero data retention (ZDR) eligibility you checked. Send its ID on each request for that customer and never reuse the profile for anyone else. By setting the mark, you tell Anthropic that you established eligibility as your terms require. Where the terms require records, you also state that you hold them, and Anthropic might audit them.